When a tool call in Claude Managed Agents (beta) pauses and waits for approval, the client answers by sending `user.tool_confirmation`. To review every call to a built-in tool, give that tool the value `always_ask`. The other values are `always_allow` and `auto`, and `auto` has the server evaluate each call and run those it judges safe without involving your client. The per-tool field holding the value is `permission_policy` (`PermissionPolicy` in Go and C#, `permissionPolicy` in PHP and Java). It replaces the Claude Agent SDK's `can_use_tool` and `permission_mode` (`canUseTool` and `permissionMode` in TypeScript).